To see the CloudFormation template that AWS CDK synthesizes, run `cdk synth`. Comparing the deployed stack with the current state is the job of `cdk diff`, while `cdk list` shows all stacks and `cdk deploy` performs the deployment. Removing the stack takes `cdk destroy`, which deletes resources and is flagged with a warning for that reason. These five appear under "Useful Commands" in the infrastructure README of the archived GitHub repository anthropics/riv2025-long-horizon-coding-agent-demo.